**Glossary: prompt caching and operator instructions in the Claude API**

**Breakpoint.** A `cache_control` marker, such as `{"type": "ephemeral"}`, on a content block. The prompt is cached up to that marker, and caching is a prefix match on exact bytes.

**Shared prefix, varying suffix.** A request pattern in which many calls open with the same large preamble (few-shot examples, retrieved docs or instructions) and close with a different question. The breakpoint belongs at the end of the shared part. Marking the end of the whole prompt includes the unique question in each entry, so every request writes its own cache entry and none is ever read.

**Top-level `system` edit.** A change to the request's `system` field partway through a conversation. Because `system` renders ahead of `messages`, the change sits before the entire history, and every previously cached turn is processed again without the cache.

**Mid-conversation system message.** An entry with `role: "system"` appended to `messages`, available with no beta header on supporting models and platforms (Claude Opus 4.8 and Claude Sonnet 5.5 are examples; Claude Sonnet 5 is excluded). It lands after the history, so the cached prefix stays intact. It is also the non-spoofable operator channel.

**`<system-reminder>` pattern.** An operator instruction written as ordinary text inside a user turn. Its caching profile matches that of a mid-conversation system message. Its weakness is prompt injection: anything able to write to user-visible input can forge text inside user or tool content, including text that looks like such a reminder. The `role: "system"` message replaces this pattern where it is available.

**Fallback.** The route for a late instruction when the model or platform does not accept `role: "system"` entries in `messages`. The application puts the instruction in a user-turn `<system-reminder>` block, which caches just as well but remains forgeable.